**Q: Any planning tips from the Tekton team?**

Their advice was to map the whole project before building any of it. Austin Burgess, who won first place at the Claude Opus 4.8 Build Day hackathon with Holly Tang for the 3D reconstruction platform Tekton, described it this way: "We built an entire PRD and a Notion board with around 50 tickets, one for each specific task." A PRD is a product requirements document. He added, "It was almost like, here's the complete project end to end, and this is exactly what we want for each step." Once the plan was set, Burgess divided the build into separate workflows and ran them in parallel.